Ingrid, a platform engineer, can open her company's repository from the terminal with GitHub's `gh` tool. Even so, Claude Code declines to review a pull request in the cloud, reporting `Your connected GitHub account can't see <owner>/<repo>`.

A pull request ultrareview, launched with `/code-review ultra <PR#>` or `claude ultrareview <PR#>`, clones with the GitHub account connected to her Claude account, and that account can't read the repository. Because her local `gh` CLI login can read it, she connects that login to her Claude account and reruns the review:

```text
/web-setup
/code-review ultra 1234
```

The other fix is to install the Claude GitHub app at https://github.com/apps/claude/installations/new and then rerun the review. When `/web-setup` isn't available in the session, the message names only the app install. The refused launch didn't spend a free run or bill usage credits.